Only a few hundred tools exist in a CAD parts configurator, yet a long design session on `claude-opus-5-6` ends in a 400 error with `error.details.error_code` set to `available_tools_limit_exceeded`. Each part family's tool, added mid-chat, embeds an enormous schema.

Size, not just count, triggers this error in the Messages API beta for tools defined in a message (header `inline-tools-2026-09-15`). There are two byte limits, each 4 MB (4,194,304 bytes). The first applies to definitions sent after the first user message: those still available after any message can't add up to more than that. The second applies to the rendered tool text, which can't be larger than that figure. Trimming schemas or withdrawing finished part families with `tool_removal` reduces the first total. The header is accepted on the Claude API, Claude Platform on AWS, Claude Models on Google Cloud (Anthropic managed) and Microsoft Foundry.